**Reference card: served checkpoints and checkpoint files in axt-verify**

`axt-verify` verifies the Access Transparency transparency log, a beta feature of Claude Platform read through the Compliance API. It meets checkpoints (signed statements committing to the log's entries) in two ways: the API serves them, or you hand over a file with `--from` or `--from-trusted`. Each rejection below ends in exit status `1`.

**Origin, for every checkpoint.** The expected origin line is derived from the organization UUID passed with `--org`. A served checkpoint with a different origin is rejected, and a `--from` or `--from-trusted` file whose origin is not your organization's fails too. Take the UUID from the Claude Console, never from the Compliance API responses under verification. For a child organization, switch to it and open `platform.claude.com/settings/organization`, or consult the parent's list of organizations.

**Signature on a `--from` file.** It must verify under the ECDSA key built into your release. Archives signed before a key rotation have separate handling, described in Anthropic's guidance on keeping your own checkpoint archive.

**Signature on a served checkpoint.** On failure, the tool prints the key hash of each signature on the checkpoint and of the trusted key whose signature is missing or invalid, 8 hex digits apiece. Check them against Anthropic's published key fingerprints.

- *Upgrade case:* the checkpoint has the hash of the ECDSA key listed as signing on the run date, and the tool trusts a different ECDSA key. Install the release carrying the signing key. On the switch date of a planned rotation, the signing key is whichever of the old and new keys the checkpoint names.
- *Every other case,* an unlisted hash included, is a security finding.
- *ML-DSA-65:* its hash appears on checkpoints signed from February 5, 2027, and explains nothing unless that key is built into your release.